**Q: We added `inference_geo` to every Messages API call in our codebase, figuring that older Claude models would just ignore it. Some calls now fail. Why?**

Older models don't ignore it. The `inference_geo` parameter, which selects where model inference runs (`"global"` or `"us"`), is supported on Claude 4.6 and later models. A request that sends it to an earlier model is rejected with a 400 error.

Check which model the failing calls name. For those that use a model from before Claude 4.6, either drop the parameter or move them to a supported model, such as `claude-sonnet-4-6`, `claude-opus-4-6` or `claude-opus-5-6`.

A supported model can also return a 400 if the requested geo is missing from the workspace's `allowed_inference_geos` list, so look there next.